A translation agency's agent files finished documents in a shared storage service that uses OAuth. It works after each fresh sign-in and later loses access, so a developer has been replacing the token by hand.

The agency runs self-hosted Claude Managed Agents, with the tokens in an `mcp_oauth` vault credential for the Model Context Protocol (MCP) server that supplies the storage tools. To refresh the access token, the server must reach the OAuth token endpoint, and it connects only to hosts on its allowlist. If the endpoint's exact hostname is missing there, the server can't refresh the token, and the agent loses access when it expires.

With a token endpoint at `auth.example.com`, the developer lists both hosts in the settings file and applies the change:

```yaml
mcp:
  allowed_hostnames:
    - mcp.example.com
    - auth.example.com
```